A contractor has inherited a logistics company's aging routing system and plans to read through it line by line to find what makes it sluggish. He wonders what to look for and whether reading alone will be enough.

Anthropic's article "Optimize code performance quickly," dated October 6, 2025, calls this manual algorithm review. The reviewer checks the code systematically for nested loops, inefficient data structures and redundant operations, calculates time complexity (how running time grows with input size), and replaces brute-force solutions with optimized implementations. The article also names the difficulty: the work demands deep knowledge of the codebase, which a newcomer like him lacks. Modern codebases can contain upwards of hundreds of thousands of lines, and the article warns that critical bottlenecks hide in unexpected places and can escape an initial review.